Coming from web work, a developer inherits a dog-training diary for iOS 27 and finds this line, with no idea whose types it uses:

```swift
let session = LanguageModelSession(model: model, tools: [LookUpBreedTool()])
```

Here `model` is a `ClaudeLanguageModel` from Claude for Foundation Models, the beta Swift package that plugs Claude into Apple's Foundation Models framework, and `LookUpBreedTool` is the app's own type conforming to `Tool`. The rest belongs to Apple. `LanguageModelSession`, `Tool`, `@Generable` (which marks a type for structured output) and `Transcript` (the conversation's entries) are all part of the framework surface. They are described in Apple's documentation at https://developer.apple.com/documentation/foundationmodels, which is where the developer should read about them. The package's own types are the ones that configure and report on Claude, such as `ClaudeLanguageModel`, `ClaudeModel`, `AuthMode`, `ClaudeServerTool` and `ClaudeServerToolActivity`.